A home-made script at an interior-design startup checks that every role Anthropic uses on the company's bucket has some grant on the encryption key. It flags one role as broken because that role has none, and the developer is tempted to add one.

The flag is a false alarm. The bucket belongs to customer-owned storage on Amazon S3, a part of Enterprise Frontier Safeguards (EFS, in beta) on Claude Platform that keeps Sealed Safety Data in the customer's cloud account. The IAM role ending in `media-erasure` is defined with no permissions on the bucket's KMS key. It lists `media/` and permanently deletes object versions under that prefix, and it does nothing else.

The developer should change the script to expect no KMS grant for `media-erasure`. The role itself stays untouched, because Anthropic's checks fail if they find that the roles were changed.